A contractor's engagement ends on Friday, and Priya, a tenant administrator for Claude for Government, wants him to lose access to everything that day. Her plan is to turn off each app for him one after another: the desktop app, the command-line tool, and the Office add-in.

That plan uses the wrong control. The **Claude Desktop**, **Claude Code**, and **Claude for Microsoft 365** switches under **Product availability** on the admin portal's **Config** page decide which applications members can use. They turn applications off, not accounts, and they are not a security boundary.

To cut one member off from everything at once, Priya should deactivate the contractor's account. The product switches remain the tool for a different job, such as deciding that the members she manages won't use the Claude Code command-line tool.